**`ant messages create` with a PDF document block**

`ant messages create` sends a message to the Claude API from Anthropic's `ant` CLI, and it can attach a PDF from disk. The `--message` flag holds a `document` block whose source has `type: base64` and `media_type: application/pdf`. Its `data` field is an `@` reference, which `ant` replaces with the file, base64-encoding binary content automatically.

```sh
ant messages create --model claude-opus-5-6 --max-tokens 1024 \
  --message '{role: user, content: [
    {type: document, source: {type: base64, media_type: application/pdf, data: "@./scan.pdf"}},
    {type: text, text: "Extract the text from this scanned document."}
  ]}'
```